**Controlling where Office agents audit data is stored**

An organization that wants to set its own retention and encryption for audit data from Claude's Microsoft Office add-in, or to feed that data into its SIEM or observability platform, can send the telemetry to infrastructure it operates. Two kinds of customers can do this: Claude Enterprise organizations, and deployments that go directly through Amazon Bedrock, Google Vertex AI, or a gateway. The feature that makes it possible is the custom OpenTelemetry (OTEL) collector for Office agents.